Because a PowerPoint template's slide master takes care of bullet formatting, code that fills its slides should not add bullet characters to the text. Hierarchy is set through python-pptx's `paragraph.level` instead, so an item such as `("First bullet point", 1)` holds plain words plus a level, applied with `p.level = level`. Anthropic's ppt-template-creator skill, in the financial-analysis plugin of anthropics/financial-services, states this as its "No manual bullets" rule for generated skills.